**Q: We run self-hosted Claude Managed Agents, and our server sends its model calls to a Microsoft Foundry resource. Are those calls treated differently for zero data retention?**

No, they get the same treatment as other Foundry calls. Legacy zero data retention (Legacy ZDR) covers the model calls that your self-hosted Claude Managed Agents server makes, on the condition that Legacy ZDR is enabled for the Azure subscription that holds your Foundry resource.

The thing to verify is which subscription that resource belongs to. Legacy ZDR is off on Foundry unless Anthropic has enabled it for that subscription, and ZDR on a different Azure subscription or on a Claude Console organization doesn't transfer. Your Anthropic account team or Microsoft seller can answer questions about the subscription's retention settings.